**People keep mentioning "Skills" alongside Claude Managed Agents. What are they for, in a sentence or two, and are they a kind of permission setting?**

Skills are expertise that you attach to an agent so it can handle domain-specific workflows. They are filesystem-based, and they are reusable.

They aren't a permission setting. Permission policies (`auto`, `always_ask`, `always_allow`) control which tool calls can run across the agent toolset, MCP toolsets and custom tools. Skills address a different need, namely what the agent knows about doing a specialized job. Reach for a Skill when the gap is domain expertise, and for a permission policy when the question is whether a tool call should go ahead. Claude Managed Agents is in beta and uses the `managed-agents-2026-04-01` beta header.